A code-migration tool written in Rust asks Claude to rewrite large source files, and the developer wants to leave room for very long answers. He is looking for where the ceiling on response length goes when the call is streamed. In the Claude API Rust SDK, the output limit is `max_tokens`, and it is set on the request params before they are passed to `create_stream(params)`:

```rust
let params = params.max_tokens(64000);
let mut stream = client.messages().create_stream(params).accumulate().await?;
```

The first line rebinds `params` with a limit of 64000, and the second starts the stream with it. A value this large belongs on a streaming request, because above 21,333 the non-streaming `create()` fails before sending when the default timeout is in use. From there the tool can read events with `try_next()` or simply call `final_message()`.